A stop sequence is text that ends Claude's generation when it appears. Combined with structured outputs on the Claude API, it ends the JSON early only at a position where the schema permits that text, for example inside a string value. At any other position, the text counts as output that doesn't match the schema.